**pdfimages (poppler-utils)**

`pdfimages` is a command-line program from poppler-utils, and it is the tool that the `pdf` skill in the research-agent demo of anthropics/claude-agent-sdk-demos uses for extracting images from a PDF. The skill's command passes the `-j` flag, the input file and an output prefix. All images in the document are written out under that prefix as `output_prefix-000.jpg`, `output_prefix-001.jpg` and so on.

```bash
pdfimages -j input.pdf output_prefix
```